# Troubleshooting local and SSH Code sessions in Claude Desktop on 3P

These entries cover Claude Desktop on 3P (third-party) deployments that use `disableDesktopLocalSessions`, the key that turns off Code sessions running on the device.

**The MDM profile sets the key to `true`, yet local sessions still start.** Check whether a bootstrap server or the Admin Console delivers configuration. Delivered configuration replaces the MDM profile's value, even when it leaves this key out. Set the key in that configuration.

**The key is `false`, yet local sessions stay off.** Claude Code has a managed setting of the same name. A `true` there is not undone by `false` in the app's configuration.

**Code has nowhere to start a session.** With local sessions off, this happens while `sshHostAllowlist` allows no host. Add the remote hosts to that list. Connecting to `localhost` is no workaround, because SSH to `localhost` counts as local.

**A user reaches their own machine over SSH under another name.** Names for the device other than `localhost` are blocked only when `sshHostAllowlist` leaves them out. Look for an entry or wildcard that covers the name.

**A local session stopped and will not resume.** This is expected. Once the key is set, a running session ends at its next message or later and cannot be resumed.

**A Code routine is not running.** Routines set to run on the device are held for as long as the key is set.

**SSH connections sent by the bootstrap server have not taken effect.** A bootstrap-delivered `sshConfigs` value applies only after the user approves it, unless machine-scoped device management set that server's address. `trustBootstrapDelivery` overrides this default. Values from an MDM profile, the local configuration file or the Enterprise Admin Console need no approval.